**Questions from a team that runs Claude on several clouds: where does extended thinking work?**

*We set `budget_tokens` in one service. Which models accept it?*
That setting is extended thinking: `thinking.type: "enabled"` plus a fixed token budget for Claude's reasoning. It is supported on `claude-mythos-preview`, `claude-haiku-4-5-20251001`, `claude-opus-4-5-20251101`, `claude-opus-4-6` and `claude-sonnet-4-6`, and it is marked deprecated on the two 4.6 models.

*Is the list the same on every platform?*
No. The Claude API has all five models. Amazon Bedrock and Microsoft Foundry (hosted on Azure) offer it on Claude Haiku 4.5. Amazon Bedrock (bedrock-runtime), Claude Platform on AWS, Claude Models on Google Cloud (Anthropic managed and Google managed) and Microsoft Foundry (hosted on Anthropic) offer it on Claude Opus 4.5 and Claude Haiku 4.5, and as deprecated on Claude Opus 4.6 and Claude Sonnet 4.6.

*What about newer models?*
Claude 4.7 and later models reject such a request with a 400 error. Extended thinking as a whole is a deprecated legacy feature, and adaptive thinking is the recommended replacement.

*Can a Managed Agents agent take our budget value?*
It cannot, since only the Messages API lets you set a thinking budget. In Managed Agents, you set effort on the agent's model. On Claude 4.5 models, Managed Agents turns on manual thinking itself with a fixed budget that you can't change, and on newer models it uses adaptive thinking.

*Should our next service copy the setting?*
Copy it only if that service needs thinking from a model that rejects adaptive thinking. The other valid reason to use a budget is maintaining existing code until it can be migrated. Everything else belongs on adaptive thinking, even when the model accepts both modes, and effort is the control for depth and cost there.